An Admin who wants to look at their organization's Claude usage data gets a different result on each plan: the role has that access on Enterprise and lacks it on Team. Owners and the Primary Owner have it on both plans, while Users have it on neither. The permission involved is viewing usage analytics.